**Organization settings > Capabilities** is where an admin on a Claude Team or Enterprise plan sets network access for shell commands in Cowork tasks, and the choices apply to the whole organization. The controls match those on individual plans but carry other names. **Allow network egress** corresponds to **Use the internet while making files**, **Domain allowlist** corresponds to **Which sites to allow**, and **Additional allowed domains** corresponds to **Add a website**.